**Why mismatch entries climb as conversations get longer**

A dashboard that tracks thinking-mismatch entries per Claude API request only ever rises with conversation length. Once an edit to earlier history makes a `thinking` block stale, that block is rechecked and fails each time it is sent back. One edit early in a long conversation therefore yields many entries. To measure preserved-thinking problems without this inflation, count conversations with a first break and record the turn number at which the break occurred.